# Decision guide: choosing a value for `--system-prompt-snapshot` in Claude Code

The `--system-prompt-snapshot` flag (Claude Code v2.1.257 or later) controls whether a conversation keeps the system prompt text it started with. It takes `on` or `off` and works in both interactive and non-interactive modes.

**Leave the flag out for ordinary sessions.** Claude Code assembles the system prompt a single time, at the first request of a conversation, including whatever you supplied through flags such as `--system-prompt` or `--append-system-prompt`. It stores that prompt in the session and reuses it until the conversation is compacted. This storing is called recording.

**Pass `off` when the wording is still changing.** Each request then gets a freshly built prompt, which helps when you revise an instruction between `--continue` runs.

```bash
claude --continue --append-system-prompt "Draft rules" --system-prompt-snapshot off
```

**Pass `on` when you use bare mode and want recording.** Bare mode is started with `--bare` or by setting `CLAUDE_CODE_SIMPLE=1`. Outside of cloud sessions, it leaves recording off until you ask for it explicitly.

```bash
claude --bare --system-prompt-snapshot on --system-prompt "You are a Python expert"
```

**Pass `on` when an installation older than v2.1.265 needs recording with custom text.** Before that version, using any system prompt flag switched recording off, and `--system-prompt-snapshot on` was required to keep it.

| Situation | Value |
| :- | :- |
| Normal session, stable prompt | omit the flag |
| Iterating on prompt text | `off` |
| Bare mode outside cloud sessions, recording wanted | `on` |
| Before v2.1.265, prompt flag in use, recording wanted | `on` |

Before v2.1.268, neither value did anything in sessions that don't fetch feature flags.